An organization in Claude for government may want its own combination of allowed Claude models and per-user spend limits. A seat tier that the organization builds this way stays exclusive to it: no other organization can use that tier. The number of seats on it is not capped until a seat limit is set. Tiers of this kind are called self-managed tiers.